**Q: For a Python Agent SDK tool that writes data, how do I signal whether it can destroy things and whether calling it twice matters? I figured tools count as non-destructive unless I say otherwise.**

The default is the opposite. In the Claude Agent SDK for Python, `ToolAnnotations` (hints passed as `annotations` to `tool()`) has `destructiveHint`, which defaults to `True` and means the tool may perform destructive updates. For repeat calls there is `idempotentHint`, default `False`. Set to `True`, it means repeated calls with the same arguments have no additional effect.

```python
from claude_agent_sdk import ToolAnnotations

hints = ToolAnnotations(
    readOnlyHint=False,
    destructiveHint=False,
    idempotentHint=True,
)
```

Both fields are only meaningful when `readOnlyHint` is `False`, that is, when the tool isn't marked as leaving its environment unmodified. Clients shouldn't base security decisions on either hint.